When listener code in the Claude Agent SDK email agent demo needs named fields from Claude, such as `details.title`, it describes the shape twice: once as a JSON Schema for the structured response and once as a matching TypeScript interface for the handler code. Both meet in one call on the listener's `context` object, `context.callAgent`. A shortened form of the meeting example, where the interface is `MeetingDetails`:

```typescript
const details = await context.callAgent<MeetingDetails>({
  prompt: `Analyze this email and extract meeting/call details if present:

Subject: ${email.subject}
Body: ${email.body}`,
  schema: {
    type: "object",
    properties: {
      isMeetingRequest: { type: "boolean" },
      title: { type: "string" }
    },
    required: ["isMeetingRequest"]
  },
  model: "sonnet"
});
```